**Where the file ID goes when code execution needs the file**

The position of `file_id` in a Claude Messages API content block depends on the destination of the file. A PDF or picture from the Files API is referenced through a nested `source` object, as in this `document` block (an `image` block nests it the same way):

```json
{ "type": "document", "source": { "type": "file", "file_id": "file_011CNha8iCJcU1wXNR6q4V8w" } }
```

A file bound for the code execution tool carries its ID directly on the block, with no wrapper. That flat form is the `container_upload` block:

```json
{ "type": "container_upload", "file_id": "file_011CNha8iCJcU1wXNR6q4V8w" }
```